`inflation_curve` serves the fifth step, "Decompose Real Rates", of the `/analyze-swap-curve` command in the LSEG Financial Analytics Plugin. Claude calls the tool for the currency under analysis, running search first and calculate second. With the inflation breakevens in hand, it computes the real swap rate at each tenor as the nominal swap rate minus the inflation breakeven. The command is published in the anthropics/financial-services repository on GitHub.